# 401 Versus 403 in the Zoom REST API: A Comparison

The partner-built Zoom plugin in Anthropic's knowledge-work-plugins repository treats two client errors as distinct problems in its `common-errors.md` troubleshooting reference.

| | `401 Unauthorized` | `403 Forbidden` |
|---|---|---|
| Meaning | Authentication failed | Permission denied |
| Common causes | Invalid or expired token, missing `Authorization` header | Missing scopes, user lacks permission, shared access not granted |
| General solution | Refresh the access token, check the token format | Add required scopes, check the user role |

**A typical 401.** Zoom error code `200` with the message "Invalid credentials." points to a missing or invalid token. The reference gives three checks: the header `Authorization: Bearer ACCESS_TOKEN` must be present, the token should be in JWT format, and the token must be for the correct account.

**A 401 that concerns scopes.** Scopes are the named permissions attached to an access token, such as `meeting:write:admin`. Although missing scopes appear among the causes of a 403, the reference lists Zoom error code `4700`, "Invalid access token, does not contain scopes.", under HTTP 401. Its fix has three steps: go to the app on Zoom Marketplace, add the required scopes, and request a new access token with the updated scopes.

**A 403 that depends on the user.** Zoom error code `3001` can carry the message "Authenticated user has not permitted access to the targeted resource." The stated cause is that the user has not authorized shared access permissions for the app. The reference's solution is to direct that user to Zoom's support article "Allowing Apps Access to Shared Access Permissions".

Because a scope problem can surface under either status, the Zoom error code and message identify the fix more precisely than the HTTP status alone.